**So a single-agent setup is basically a model, a prompt and some tools?**

Yes, those are the three core components listed in Anthropic's guide "Building effective AI agents." The AI model serves as the reasoning engine. The prompt defines the agent's role and capabilities. The toolkit of integrations lets the agent interact with external systems and perform specific functions. The guide also describes Skills as an additional layer of capability, equipping the agent with specialized domain knowledge, workflows and best practices beyond its base training. With Skills, it says, a single agent can handle complex tasks that might otherwise require multiple specialized agents.